Run-time failures after a C# upgrade to Claude API version `2026-10-21` can come from a companion package left on an old version. For instance, `Anthropic.Mcp` at a version before 1.0.0 installs beside the new main package, yet may break during execution. `Anthropic.Bedrock`, `Anthropic.Vertex`, `Anthropic.Foundry`, `Anthropic.Aws` and `Anthropic.GoogleCloud` carry the same risk. The matching set, applied in a single upgrade, is 1.0.0 for each companion package in use and 13.0.0 for `Anthropic`, the first C# SDK version on `2026-10-21`.